Rafael's team configures one HTTP client for all outbound traffic from their booking platform, and he wants calls to Claude to go through it as well. His error handling is also untidy, with a long list of separate exception classes wherever the Anthropic Python SDK is used. The platform is on version 0.3.13.

Version 0.3.14 of the Anthropic Python SDK, released on 2023-10-11, helped with both. It added support for passing in an httpx client, so the SDK can be handed a client that the application built with the httpx library. It also exported a root error type from the package, which is a base exception class that can be caught in place of a list of specific ones. Rafael should upgrade to at least 0.3.14. Version 0.24.0 (2024-04-09) later added `DefaultHttpxClient` and `DefaultAsyncHttpxClient`.